Who controls a file, and whether the user expects Claude to rely on it, decides where its text goes when a Claude API harness delivers files append-only to keep preserved thinking valid. Suppose a stored memory or file is something the user would not expect Claude to trust. From its very first version onward, it travels exclusively in a `tool_result` block. If the user does expect Claude to follow the file, a user message is acceptable. Sole control by the developer is the condition for placing it in a `role: "system"` message.